API version `2026-10-21` of the Claude API was first used by release 3.0.0 of the Anthropic Java SDK. Every Claude API request uses an API version, and this SDK ties it to its own major version: requests use whichever API version was current when that major version was released. Upgrading to a new major SDK version is therefore how an application moves to a new API version.